**Go code gets a 403 saying it's "not allowed to set" something on a vault credential**

Hi all, I've been staring at this for a while. My Go program runs in a Claude Managed Agents cloud sandbox with `limited` networking and sends a vault credential request to the Claude API. Which part of my request is it objecting to?

**Answer:** It objects to the contents of `Auth`, the name that Go and C# use for the `auth` field. In Claude Managed Agents (beta), vault credential requests from a `limited` sandbox that fail because of what they set there return 403, with a message beginning:

```
Requests sent from a sandbox with restricted network access are not allowed to set
```

Send that request from outside the sandbox.